**Q: What's the rollout sequence for Claude Desktop with our own inference provider? Can I test it first?**

Claude Desktop on third-party (3P) is the Claude Desktop app plus a configuration that points to your inference provider. The setup has five steps:

1. Review the system requirements and check device readiness.
2. Prepare the inference provider, such as Amazon Bedrock, Microsoft Foundry, or an LLM gateway.
3. Allow network access to the required hosts.
4. Deliver the configuration through the Enterprise Admin Console, MDM, or a bootstrap server. With the Claude API as provider, use MDM or a bootstrap server.
5. Install the app on users' devices, then verify the deployment.

For a trial, you can set up a single machine and try Claude Desktop on 3P there before the rollout.